Third-party plugins are being phased out of the marketplace file that Anthropic keeps in its anthropics/claude-plugins-official GitHub repository. The change is gradual: the README says the file "will be reduced over time to Anthropic's own plugins." Outside developers are told to submit at claude.ai/directory/manage. The file undergoing this reduction is `.claude-plugin/marketplace.json`.